**Q: Our alert messages are pretty detailed. I'm assuming a monitoring integration is optional polish for claude-tag-oncall, right?**

That assumption is mistaken, according to the plugin's README, which describes a monitoring connector as "extremely important, not a nice-to-have". claude-tag-oncall is the plugin in anthropics/claude-tag-plugins that gives @Claude oncall skills in Slack. When no connector exists, there is no live metric access at all. An investigation then reads the text of the alert instead of the signal itself, and it cannot establish onset (when the problem began), magnitude (how large it is) or scope (what it affects). The plugin will still start without a connector, but those three questions stay out of reach.